In a drone survey company's nightly job, step one downloads the log's signed size-and-hash statement and leaves it as a build artifact. Later pipeline runs reuse that artifact, and they keep reporting that recent access events fall outside the log.

The statement is a checkpoint of the Access Transparency transparency log, which is in beta and read through the Compliance API. A checkpoint states the tree size at signing time. A reused one hides the log's current size, so newly served events look uncovered. Never cache it, and request it again on every run:

```bash
curl --fail-with-body -sS \
  "https://api.anthropic.com/v1/compliance/transparency_log/checkpoint" \
  -H "x-api-key: $ANTHROPIC_COMPLIANCE_ACCESS_KEY" \
  -H "anthropic-version: 2026-10-21"
```

The response carries `Cache-Control: private, no-store`. Durably keeping the last checkpoint you verified is a separate, needed practice: it is the starting point for a consistency proof, and it does not replace the latest checkpoint.